Ingrid is building a server that lets Claude read recipe files for a cookbook editor. She wonders what should happen when a request names a recipe that does not exist, and she has started designing her own format for error messages.

Version 1 of the MCP Python SDK, the Python library for Model Context Protocol servers, lets her skip that design. Error handling in tools integrates with ordinary Python exceptions, so she checks the ID and raises a `ValueError`:

```python
@mcp.tool(
    name="read_doc_contents",
    description="Read the contents of a document and return it as a string."
)
def read_document(
    doc_id: str = Field(description="Id of the document to read")
):
    if doc_id not in docs:
        raise ValueError(f"Doc with id {doc_id} not found")

    return docs[doc_id]
```

The `if` check catches requests for non-existent documents. In this code, `mcp` is a `FastMCP` server, `docs` is her dictionary of contents, and `Field` comes from `pydantic`. Her project installs `"mcp[cli]<2"`.